**I'm new to this. When the Claude content moderation cookbook says "content moderation", does it just mean deleting bad user comments after they're posted?**

No, its definition is broader and applies earlier. The "Content policy enforcement with Claude" cookbook in Anthropic's claude-cookbooks repository defines content moderation as checking content against a written policy before it goes out, then choosing among three outcomes: publish it, reject it, or send it to a human reviewer. User comments are only one input. Sellers create listings, advertisers submit creatives, and a company's own marketing team drafts campaigns that legal has to clear. The policy itself is a plain-English document written by a policy, legal or brand team, and the content arrives continuously, often at volumes no human team can keep up with.